**Worked example: classifying three workloads before linking**

A retailer uses Claude in three workloads and plans to link its cloud accounts in Anthropic's Verification Portal. For AWS accounts and Google Cloud projects, the portal can ask whether the account is for **Internal use** or **Customer use**, so the team classifies each workload first.

*Workload A: a coding helper for the retailer's engineers.* Coding help for your own team is one of the listed forms of **Internal use**, along with assistants and data analysis for you or your team.

*Workload B: a free shopping assistant on the public website.* Shoppers pay nothing for it, and one engineer proposes calling it internal for that reason. Price doesn't matter here. People outside the business use the service, which makes it **Customer use**.

*Workload C: a feature in the customer app that shows Claude-written review summaries.* Shoppers read the summaries and never type a prompt. It is still **Customer use**, since that category includes products whose end users can't prompt the model.

Internal use and customer use belong in separate accounts, so the team puts A in one AWS account and B and C in a second. The split matters because some access levels work only with an account marked **Internal use**, and only the first account fits that label.

For each account, the team selects its answer and clicks **Verify**. After the portal confirms the link, they finish the remaining prompts and click **Done**. The account page that opens shows the status **Linked**.